**Q: Zoom Video SDK on Windows, C++. Which callbacks for join/leave tracking?**

Inherit from `IZoomVideoSDKDelegate` and override `onSessionJoin()`, `onUserJoin` and `onUserLeave`. The Windows/C++ `UsageTracker` in the minutes-calculation guide of the partner-built Zoom plugin (anthropics/knowledge-work-plugins) is built that way. Both user callbacks receive an `IZoomVideoSDKUserHelper*` and an `IVideoSDKVector<IZoomVideoSDKUser*>*`. Loop over the vector with `GetCount()` and `GetItem(i)`, and read each user with `getUserName()` and `getUserID()`. In the join handler below, `ParticipantUsage` is the tracker's per-user struct and `participants` is its map from user ID to that struct.

```cpp
void onUserJoin(IZoomVideoSDKUserHelper* helper,
                IVideoSDKVector<IZoomVideoSDKUser*>* users) override {
    for (int i = 0; i < users->GetCount(); i++) {
        auto user = users->GetItem(i);
        ParticipantUsage usage;
        usage.name = user->getUserName();
        usage.joinTime = std::chrono::system_clock::now();
        participants[user->getUserID()] = usage;
    }
}
```